An operator at a manufacturing firm allowed `mcp.example.com:443` on the firm's self-hosted Claude Managed Agents server so that a quality-control agent could reach `/tickets`. The same host serves other paths on that port. He assumed those were out of reach because he had listed a single URL for workload authorization grants, the beta feature that gets each agent an OAuth access token:

```yaml
agent_identity:
  wag:
    authorization_servers:
      - issuer: https://login.example.com
        urls:
          - https://mcp.example.com/tickets
```

That assumption is wrong. Anyone who can save an agent or start a session can have the server send MCP requests to any path on allowed hosts and ports, and the `urls` setting doesn't limit those requests.

He should review everything served on each host and port in `mcp.allowed_hostnames`, and never allow a port where a service trusts requests from his network.